# Q&A for the policy owner of a nonprofit's Claude account

The policy owner is the person staff consult under Claude Academy's example AI use policy for nonprofits on Team or Enterprise plans.

*The development team wants Claude connected to our CRM. Does that need my involvement?*
Yes. Connecting Claude through a connector to a new system of record, whether CRM, case management or finance, is an ask-first item. The team comes to you before starting.

*What other requests should I expect?*
Apart from client-identifying information, the ask-first list names bulk donor exports, wealth screening and major-gift research on named individuals; HR and personnel matters such as hiring screens, performance write-ups and investigations; and filings or formal responses prepared for a regulator, auditor or attorney.

*Does a new connection affect the review schedule?*
It can. The example policy is revisited in 90 days, but earlier if the organization connects a new system that holds client information or if Anthropic changes how it handles data. A case management system with client records would bring the review forward.

*Whose names go at the bottom of the policy?*
Yours with your title, the Claude account's Primary Owner with a title, and the executive director who approved it, along with the date.

*Our policy says memory is on. What do I tell staff?*
Tell them to turn it on in Claude under Settings > Memory, so that Claude retains the organization's context between chats. The example organization, Riverbend Community Services, words it this way: "Memory: on. Switch it on under Settings > Memory so Claude keeps Riverbend's context between chats."